**Q: MCP step-up authorization: what are the steps, in order?**

Step-up authorization is how a Model Context Protocol (MCP) client obtains an access token with more scopes after a scope-related error. The MCP authorization specification (version 2026-07-28, for HTTP-based transports) lays it out in four steps:

1. **Parse the error information** from the authorization server response or the `WWW-Authenticate` header.
2. **Determine the required scopes** as the union of the scopes the client previously requested and the scopes in the current challenge.
3. **Initiate (re-)authorization** with that scope set.
4. **Retry the original request** with the new authorization, no more than a few times.

A request that still fails after those retries counts as a permanent authorization failure.